**`store.readiness_grace_seconds`**

`store.readiness_grace_seconds` sets the Claude apps gateway's readiness grace period, during which `/readyz` keeps reporting ready after the store stops answering. To keep signed-in developers working through a short Postgres outage such as a database failover, set it longer than the failover takes, for example `300`. Keep it as low as covers the failover: with spend limits on and the default fail-open behavior, requests through a replica that stays ready are unmetered until Postgres recovers. It requires Claude Code v2.1.282 or later on the gateway server.